# Design Note: Where People Stay in Control of an Offer Workflow in Claude Cowork

An offer package produced in Claude Cowork includes a candidate email, a filled offer, and a screenshare deck. The workflow leaves four decisions with the people who run it.

**Access to systems.** Claude is more powerful when it works directly with your systems, and it does so through connectors. You add one connector per tool that Claude should use, and you decide the permissions and access.

**Approval of the numbers.** The wording of the request sets the status of the output. Writing "Fill out the offer fields for my review" makes the filled offer a draft that you approve. Until someone has checked the numbers, nothing is sent to the candidate or to signature.

**The standards Claude follows.** A skill is how your rules persist. You explain things like email tone and branded deck layout in a few minutes of conversation, then ask:

```
Make what we've done in this task so far into a skill called /offer-package.
```

The new skill gets a review from you, and you save it if Claude hasn't already. From then on it runs with your standards.

**Who uses the result.** Because `/offer-package` carries the offer template, the email tone, and the deck layout, sharing it spreads those standards across the hiring organization. Recruiters and hiring managers all produce offer artifacts at one level of quality, and a candidate's experience is consistent no matter which team is making the offer.